Offering zero data retention, abbreviated ZDR, to the end customers you serve involves agreeing to a set of terms. For a business running on Claude Models on Google Cloud (Anthropic managed), and likewise for one on Claude Platform on AWS, the agreement happens inside the Verification Portal. The terms to look for there are titled **Platform Zero Data Retention terms**, and you are the party that accepts them.